**Broadcast emit in MCP Events server SDKs**

Broadcast emit means calling `server.emit()` without naming a subscription. In the non-normative SDK guidance of SEP-3415, the Model Context Protocol (MCP) Events Extension (2026-10-05), the SDK then fans the event out per active subscription for that event name, calling the author's `match` hook and then `transform`. `match` decides who receives the event, and `transform` shapes each subscriber's payload. The pattern suits upstreams that deliver every event regardless of subscription arguments. In Python:

```python
async def on_pagerduty_webhook(payload):
    server.emit(Event(
        name="incident.created",
        data={"incidentId": payload["id"], "severity": payload["severity"], ...}
    ))
```